**Listing the sessions of particular projects**

*New to the Compliance API. How do I pull sessions for just one or two projects instead of our entire Claude Enterprise organization?*

Add `project_ids[]` to the remote session list request. It accepts from 1 to 10 values:

```bash
curl --fail-with-body -sS -G \
  "https://api.anthropic.com/v1/compliance/apps/sessions/remote" \
  -H "x-api-key: $ANTHROPIC_COMPLIANCE_ACCESS_KEY" \
  -H "anthropic-version: 2026-10-21" \
  --data-urlencode "organization_ids[]=91012d09-e48b-438e-a489-1bebfd8fa6f9" \
  --data-urlencode "project_ids[]=chan_01Hq7ZkXw3Tn5vB8mRc2LdPy"
```

Only projects in the new projects experience work with this filter. Their IDs begin with `chan_`, and they have `is_coordinated` set to `true`. Get the IDs from the List projects endpoint. The `organization_ids[]` value is the project's `organization_uuid`, which you need when your key can read more than one organization, since the request has to cover exactly one. Repeat the `project_ids[]` parameter to add a second project.